Error 2 (Internal_Error) is what the Zoom Video SDK for Linux returns when an SDK call comes from a background thread, according to the video-sdk/linux skill of the partner-built Zoom plugin in `anthropics/knowledge-work-plugins`. The skill's rule has no exceptions: all SDK calls belong on the main thread. Code running in a background thread that needs the SDK should therefore schedule the call on the GLib main thread, and the tool for doing so is `g_idle_add()`.